The `oauth_scope` of a Workload Identity Federation rule works as a ceiling: the minted Claude API token can never exceed it. Effective permissions are the intersection of the rule's scope and the target service account's role. For example, a rule scoped to `workspace:developer` that targets a service account with the `admin` role yields Claude API access in the rule's workspace only.